A retired art teacher keeps his poster designs in a Printify shop. He would like help with the listing text, but he worries that an assistant might change his products before he has seen the new wording.

The Print on Demand Listings for Etsy plugin, from the Claude marketplace on claude.com, puts his approval ahead of the save. It works with a seller's Printify shop in a set order. Claude reads the product first, then researches keywords, then writes the listing text. The text goes back to the product in Printify only after the seller approves it. For the teacher, that means he reviews the Etsy title, the 13 tags and the description for a poster, and Claude saves them once he has agreed.